**Troubleshooting: a feature is missing from the Anthropic TypeScript Vertex SDK**

When a feature can't be found in Anthropic's TypeScript package for Google Vertex, first compare the installed version with the release that introduced the feature.

**Symptom: tools work, but the `toolRunner` helpers are absent.**
The two shipped separately. Tool support was added in 0.4.0 (2024-05-30), while client support for `toolRunner` helpers came in 0.14.0 (2025-09-17). An installed version from 0.4.0 up to the 0.13 line explains the gap. Upgrade to 0.14.0 or later.

**Symptom: the client has no middleware support.**
Middleware was added to the client in 0.17.0 (2026-06-05). Earlier versions predate it.

**Symptom: partial tool JSON input in a stream isn't parsed lazily.**
Version 0.18.0 (2026-06-18) changed streaming so that partial tool JSON input is parsed lazily. Upgrading only as far as 0.17.0 for middleware stops one release short of this change.

**Symptom: the SDK doesn't include `claude-sonnet-5-5`.**
That model was added in 0.20.0 (2026-09-28), so check whether the project is pinned below it.

**Symptom: Claude Opus 4.1 shows as deprecated after an upgrade.**
This isn't a fault in the installation. Version 0.17.0, the release that brought middleware, also marked Claude Opus 4.1 as deprecated.

A move to 0.20.0 covers the first four entries at once, since `toolRunner` helpers, middleware, lazy parsing and `claude-sonnet-5-5` were all added at or before that version. The deprecation mark on Claude Opus 4.1 dates from 0.17.0, so that upgrade passes it too.